# The parts of a Model Context Protocol setup

The Model Context Protocol (MCP) is a communication layer that supplies Claude with context and tools, and it does so without requiring the developer to write a large amount of tedious integration code. Its basic architecture has a client side and a server side, with outside services behind the servers.

**The MCP Client.** The client role belongs to the developer's own server. That server connects to MCP Servers, and one client can connect to more than one of them. The same server also exchanges messages with Claude, so it communicates in both directions with two parties: Claude on one side and the MCP Servers on the other.

**The MCP Server.** An MCP Server holds three kinds of things: tools, prompts, and resources. A tool consists of a schema, which defines it, and a function, which implements it.

**The outside service.** Each MCP Server is an interface to something external, such as GitHub, AWS, or a database. It wraps that service and offers pre-built tools that Claude can use.

The word "server" names two different things in this picture. The developer's server is the application being built, and in MCP terms it is the client. An MCP Server is a separate, specialized component that stands in front of an outside service.

An application that needs both GitHub data and database data shows the arrangement. Its server acts as the MCP Client and connects to two MCP Servers. One of them wraps GitHub and the other wraps the database, and each calls its own outside service.